# Worked example: unlinking a user profile after a 503

An app built on Claude Platform OAuth (beta) needs to end all of its connections on one user profile. A connection is a customer's approved link to the app, identified by an `ocon_` ID. The back end posts `user_profile_id` and its client authentication parameters to `https://auth.claude.com/v1/oauth/revoke`.

**First attempt.** The answer is `503`, so the request stopped partway. Suppose that it ended one connection before stopping. That connection remains ended.

**Retry a few minutes later.** After backing off, the app sends the same `user_profile_id` with a new client assertion, the JWT that its identity provider signs. The retry finishes the job and returns HTTP 200:

```json
{
  "revoked_connection_ids": ["ocon_01HV9Z"]
}
```

Only the connection ended by this request is listed. The one that the failed attempt ended is left out.

**Variation: the retry runs two days later.** A `user_profile_id` retry belongs within a day of the failure. Past that point it still ends active connections, but it doesn't revoke what remains of the connections that the failed request ended, such as their OAuth tokens. To revoke those remains, the app sends one request for each `connection_id` it has stored. Requests by `connection_id` have no such window and can be retried at any time.

**Variation: the profile has many connections.** Instead of `503`, the endpoint returns `invalid_request` because the profile has too many connections for one request. Some may already have been ended, and the app ends the rest by sending each `connection_id`.

Both variations depend on stored IDs. For a billing connection, the token endpoint returns `connection_id` only at the `authorization_code` exchange, so save it then.